The `storage` block type of Claude Code's self-hosted Agent Proxy reaches beyond the proxy's own cloud identity. If `SELF_HOSTED_AGENT_PROXY_BLOCK_DANGEROUS_CLOUD_CALLS` is set to `all` or lists `storage`, S3 and Cloud Storage copies made with another credential, such as a saved key, can also fail. No other block type applies to those credentials, so limit them with their own permissions.